**Why does my allowlist check reject WebSocket URLs on hosts I've allowed?**

*I based my function on Anthropic's example URL policy for the browser toolset. `wss://example.com` fails even though `example.com` is on the list.*

The host isn't the problem; the scheme is. The example policy for the beta browser toolset in the Python and TypeScript SDKs allows only `http` and `https` URLs, plus `about:blank`. Its Python check ends like this, where `parts` is the parsed URL and `listed` says whether the host is allowed:

```python
return parts.scheme in ("http", "https") and listed
```

Both `ws://` and `wss://` URLs are therefore refused. Rewrite the scheme first: turn `ws://` into `http://` and `wss://` into `https://`, and then hand the result to `is_allowed()` (`isAllowed()` in TypeScript), the example's URL-checking function.